To judge whether compaction reduced the bill for a long Claude API session, a developer has to include the price of the summary itself. The server-side summarize-and-continue edit issues a summarization call, and billing treats that call the same as an ordinary request. The place to look for it is `usage.iterations`.